Before letting his consultants take their chats to a new desktop app, a workspace owner named Farid asks a practical question: once downloads are allowed, what exactly will each person get? One consultant hopes to pull a teammate's conversations as well, to reuse her research.

On a claude.ai Team or Enterprise workspace, the **Allow members to export their own data** toggle enables member data export, which the consultants need in order to import workspace history into Claude Desktop on third-party (3P). The toggle does not expose one member's data to another. Each member can download only their own history, so the consultant's export won't include his teammate's conversations. Farid finds the toggle on claude.ai under **Organization settings > Data and privacy**. It is off by default, only workspace owners see it, and it can't be turned on in a HIPAA-ready organization.